**I've been using AI tools for years and assume weak Claude Cowork results mean my prompt needs polishing. Right?**

Probably not, according to Austin Lau, growth marketing lead at Anthropic. In his June 2026 article on getting started with Claude Cowork, he wrote that the gap between a mediocre output and a great one "is almost never your prompt, but whether you're providing enough rich context for Claude to work with." In his steps, giving Claude something to work with means dropping in files, pointing it at a folder on your computer, or connecting an app you use often, such as Slack, Gmail, Notion or a CRM. On his view, the supplied context is the first thing to check when a result disappoints.